**Worked example: archiving and reviving a server in the MCP Registry**

Priya maintains `io.github.my-username/my-server`, which has several versions published in the MCP Registry, the Model Context Protocol service at `https://registry.modelcontextprotocol.io` (currently in preview). She stops work on the project and wants the whole server out of discovery.

Unpublishing in the MCP Registry is done by setting the status to `deleted` through `mcp-publisher status`. Since every release should go, she uses `--all-versions` and leaves off the version number:

```bash
mcp-publisher status --status deleted --all-versions --message "Project archived" \
  io.github.my-username/my-server
```

Her server is now hidden from discovery, yet its metadata survives. The registry never permanently removes server metadata, and the `deleted` status preserves the historical record.

Months later a colleague offers to help, and Priya resumes the project. A deleted server can be restored, so she sets its status back to `active`.

She then notices outdated details in the metadata of her last release, version 1.2.0. Restoring the server gives her no way to rewrite that entry, because the metadata of a published version is immutable, similar to npm. She corrects the details in a new `server.json`, gives it the version string 1.2.1, which she has never used before, and submits it.

Each goal called for a different action: status `deleted` to hide the server, status `active` to bring it back, and a new `server.json` with a unique version string to change its metadata.